# Design note: origin and scope of configuration in Claude Code

Behavior in a Claude Code session can come from settings files, plugins, skills, managed settings, and built-in lists. Four changes from March 2026 affected which of these applied, who was affected, or what the user was shown.

**Naming the origin of a hook.** When a hook required confirmation, version 2.1.75 (March 13, 2026) displayed its source in the permission prompt as settings, plugin, or skill. The release also cut routine output by suppressing async hook completion messages by default, leaving them visible with `--verbose` or in transcript mode.

**Choosing between two plugins with one name.** Version 2.1.74 (March 12, 2026) let a local development copy loaded through `--plugin-dir` win over an installed marketplace plugin with the same name. Managed settings formed the exception, because a plugin they force-enabled was not overridden.

**Keeping a removal personal.** For project-scoped plugins, version 2.1.71 (March 7, 2026) had `/plugin uninstall` disable the plugin in `.claude/settings.local.json` instead of modifying `.claude/settings.json`. The stated reason was that the change should not affect teammates.

**Extending bash auto-approval.** The bash auto-approval allowlist grew in two steps:

| Version | Date | Commands added |
|---|---|---|
| 2.1.71 | March 7, 2026 | `fmt`, `comm`, `cmp`, `numfmt`, `expr`, `test`, `printf`, `getconf`, `seq`, `tsort`, `pr` |
| 2.1.72 | March 10, 2026 | `lsof`, `pgrep`, `tput`, `ss`, `fd`, `fdfind` |

The 2.1.72 additions were described as reducing permission prompts for common read-only operations.